Wordsmith, which builds AI-powered technology for in-house legal teams, chose Claude after a comprehensive evaluation spanning 40 different use case categories. Anthropic's case study on Wordsmith reports that Claude scored approximately 30% better than alternatives in the company's own legal evaluation suite. The case study calls this a massive change, because Wordsmith typically saw single-digit improvements. It does not name the Claude model version that was tested.